**How long does an archived session's worktree stick around?**

*My Claude Desktop Code session got archived with half-finished, uncommitted edits in its worktree. Are they still recoverable, and for how long?*

They should still be on disk, unless you chose **Archive anyway** at a prompt about uncommitted changes, or the only changes were untracked files and a pull request Claude opened in the session has merged. In any other case with uncommitted changes, the worktree stays with its changes intact.

For a local session there is a time limit: Desktop removes the worktree and the changes about 30 days after the session was archived or you last opened it, whichever is later. To keep the work, open the session from your archived sessions and select **Unarchive**.